**Q: Got an example prompt for intercompany recon in Claude Cowork?**

Point Claude Cowork at a folder with both subledger exports and the FX rate sheet, then use this:

```
Reconcile the March intercompany balances across both subledgers. Normalize FX to USD at the month-end rate, fuzzy-match by amount and reference, and sort the differences into timing, rounding, and true breaks. For every true break, draft the journal entry with Dr/Cr, memo, and support reference, and write the recon workbook to this folder.
```

The prompt names your categories, the matching method, and every part of the journal entry. It works whether or not the Finance plugin is installed.